**Q: I've seen both 482 and 478 given as the size of Anthropic's SWE-bench Pro set. Is one a typo?**

Both numbers are correct. Anthropic's subset of SWE-bench Pro, a software engineering benchmark, has 482 problems. The Claude Opus 5.5 and Claude Sonnet 5.5 runs used a version whose grading containers can reach only internal package mirrors, and that removes four problems. One is dropped because its test needs a live website. On three more, the reference solution fails in that environment.

Comparisons for Claude Opus 5.5 and Claude Sonnet 5.5 therefore use the remaining 478. The Claude Fable 5.1 figures placed beside Opus 5.5, and the Claude Sonnet 5 figures placed beside Sonnet 5.5, are counted over those 478 too. Claude Fable 5.2 comparisons use a smaller set of 463.